`CLAUDE_CODE_AUTO_MODE_SERVER` controls whether Claude Code asks the server to review auto mode actions, and the value `0` stops it from asking. The environment variable requires Claude Code v2.1.271 or later, and on a direct connection to the Anthropic API it requires v2.1.281 or later. From February 16, 2027, Claude Code v2.1.345 or later ignores the `0` outside cloud sessions.

```bash
export CLAUDE_CODE_AUTO_MODE_SERVER=0
claude
```